Reviewing a pull request for a warehouse inventory assistant, a senior engineer sees a comment: "handle cut-off replies later, probably rare." She wants to know which features in the app are really exposed when a reply is halted partway.

The behavior in question is Claude Platform's streaming refusal: a safety classifier stops a response while it streams. It matters when an app does any of four things:

1. Shows text to users as it arrives.
2. Acts on partial output, such as a tool call, before the response ends.
3. Keeps a conversation going after a stream stopped early.
4. Follows the events of a Managed Agents session (beta).

The inventory assistant displays live text, adjusts stock through tool calls, and holds multi-turn chats, so the first three apply. Each of those paths should check the Messages API stop reason for `"refusal"` when the stream ends.